**When the old Secret can be deleted after swapping a proxy file**

Two results must be in hand before the old Secret goes away: a passing `API:` line from `doctor`, and a session that works through the proxy. They come at the end of swapping a file for the self-hosted Agent Proxy, which Claude Code runners use, in a Kubernetes pod. Earlier in that procedure, you build a fresh Secret, switch the pod to it, and let the rollout complete. The fresh Secret must carry every other file the pod read from its predecessor, alongside the replacement.